**I keep seeing "Cowork" mentioned alongside Claude. What is it, in plain terms?**

Claude Cowork is an agentic way of working with Claude, meaning that Claude carries out a job for you instead of only replying to messages. It can run on your computer and complete work across three kinds of places: your files, your browser and your tools. That is the main contrast with Claude Chat, the conversational mode available on web, desktop and mobile, where you steer each turn yourself. In Cowork you describe the goal, Claude does the work, and you review what comes back.